A general counsel at a mid-sized manufacturer has three recurring jobs on her desk: watching for new rules, reading contracts and remembering when agreements come up for renewal. She would rather start from something already shaped for that work than from a blank chat window.

Anthropic's "Claude for legal teams" offering is built around legal artifacts, which are ready-made templates that a team can edit to make its own. They are built for legal work, from scanning regulatory change to reviewing contracts to tracking renewals. Anthropic describes them as new ready-to-use tools for daily tasks. To fit one to her company, she can ask Claude to tailor it, and she can add her team's own data and plugins. A legal plugin combines tools, skills and integrations to tune Claude to an industry.